Before upgrading, a vendor of veterinary clinic software lists what its current setup leans on: a quicker-response option for the front desk, overnight jobs that write extremely long care handbooks, and a helper on Amazon Bedrock that operates an old desktop scheduler by clicking and typing.

Each item needs rethinking for Claude Opus 5.6 or Claude Sonnet 5.6. Neither model has fast mode, unless the docs list it. Neither has 300K batch output, so the handbooks must be planned around the 128K max output.

The screen-operating helper uses the earlier `computer_20251124` computer use tool. That tool is not available on Claude Opus 5.6 or Claude Sonnet 5.6 on any platform, and Amazon Bedrock is no exception. The newer `computer_toolset_20260801` is the toolset that Claude Opus 5.5 already needed for computer use.